An office manager at an HVAC company prints several reports and leaves them on the owner's desk. The owner needs to tell at a glance whose each page is, what it's for and how old it is. Anthropic's Small Business plugin builds this into its artifact style guide: every artifact, the HTML page a skill produces, opens the same way. The `.page-header` carries the business name, the page's job in one line, and when it was generated. If no business name is known yet, the plugin name stands in. There is no hero and no illustration, since the guide treats these pages as operating tools, not pitches.

```html
<header class="page-header">
  <div class="brand-mark">RM</div>
  <div>
    <h1>Cash Flow Snapshot</h1>
    <p class="meta">Ridgeline Mechanical · Generated Aug 21, 2026</p>
  </div>
</header>
```

In this example from the guide, the heading states the job and the `meta` line gives the name and date.